**I assumed I could hand my prompt to `messages:` as a plain string in the Ruby SDK. What shape does it actually want?**

It wants an array. In the Anthropic SDK for Ruby, the `messages` argument of `messages.create` is a list of hashes, and each hash has a `role` key and a `content` key. Your prompt string goes under `content`, while `role` says who is speaking, which is `"user"` for your own text:

```ruby
message = anthropic.messages.create(
  max_tokens: 1024,
  messages: [{role: "user", content: "Hello, Claude"}],
  model: Anthropic::Model::CLAUDE_OPUS_5_6
)
```

In this snippet, `anthropic` is a client built with `Anthropic::Client.new`. Notice the square brackets: a single message is still wrapped in an array.